Version v2.x of the Zoom Video SDK for Linux, a C++ library, is the release line behind one set of Claude plugin guidance on Linux video development. Anyone checking which SDK version that guidance reflects will find the line "Based on **Zoom Video SDK for Linux v2.x**" in the video-sdk/linux skill of the partner-built Zoom plugin, kept in `anthropics/knowledge-work-plugins`.